**Troubleshooting the Claude Code self-hosted environment test script**

These entries cover Claude Code's example bash test for self-hosted environments, the public beta on Team and Enterprise plans that runs cloud sessions on your own runner image. The script reads replies from files that a capture Stop hook on the same host writes under `E2E_REPLY_DIR`.

**It stops immediately, asking for `CLAUDE_TEST_ENVIRONMENT_ID`.** Neither that variable nor its legacy spelling, `CLAUDE_TEST_POOL_ID`, is set. Copy the `ccpool_...` ID from the environment's detail dialog on the admin page, or take it from the create-environment call's response.

**It stops immediately over `E2E_REPLY_DIR`.** An unset variable ends the run. So does a missing directory, which prints `FAIL: E2E_REPLY_DIR (...) does not exist. The Stop hook on the runner needs it.` Create the directory and export the variable to the runner process as well.

**It fails with `not in ... within 90s`.** The script checked `$E2E_REPLY_DIR/<session_id>.txt` every second with `grep -qF` and never found the expected phrase. If the environment starts slowly, adjust the 90-second timeout to its cold-start time. Also confirm that the hook was installed before the runner started, because a hook added later needs a runner restart.

**The dispatch command doesn't accept your flags.** `--environment` (Claude Code v2.1.224 or later) doesn't support `--output-format stream-json`, so use `--output-format json` as the script does. Remove any flag that resumes, attaches to, or preconfigures a session, such as `--resume`, `--continue`, `--teleport`, `--session-id` or `--init-only`.

**`--cloud` is rejected next to `--environment`.** That happens when `--cloud` carries a session ID or URL, or carries a description in a non-interactive run. A bare `--cloud` is handled as though it weren't there, and a description serves as the task only from a terminal.